**Our self-hosted Managed Agents server sits behind a couple of proxies. The release and settings look right, yet the console doesn't show risk detection. Could the proxies be responsible?**

Yes, they're one of the causes to check. Every proxy has to pass this path through:

```text
/cma-server/console/features
```

The request must also keep the caller's `Authorization` header. Since you have more than one proxy, review each of them for both conditions: that it forwards `/cma-server/console/features`, and that it leaves the caller's `Authorization` header on the request. Fixing only the outermost proxy isn't enough if another one blocks the path or drops the header.